Background compaction, a beta feature of Claude Platform, has a timing rule for its swapped history, the history in which the compaction block has replaced the summarized messages. The application should send that history on the first request after the block arrives. The reason concerns thinking: turns keep happening while the summary is being written, and sending the swapped history right away keeps the thinking produced during that period valid.